Using memory stores together with a self-hosted sandbox in Claude Managed Agents brings in its own set of names. A developer combining the two features deals with a pair of sync settings, spelled `memory_sync_deletions` and `memory_sync_interval`. The combination also involves `ANTHROPIC_WORK_SECRET`. That name differs from `ANTHROPIC_ENVIRONMENT_KEY`, which is another identifier in the self-hosted sandbox setup, so the two should not be confused.